**When SSH login succeeds but Claude Code doesn't run on the remote machine**

After Claude Desktop logs in to a remote machine over SSH, it still has to copy Claude Code into `~/.claude/remote/` on that machine and start it. Either step can fail even though the login itself went through. Desktop reports such a failure as `Couldn’t set up Claude Code on <host>`, `Claude Code won’t start on <host>`, `Setup didn’t finish` or `Remote setup failed`. Seeing any of these tells you that the problem lies in the remote setup and not in signing in.